**Troubleshooting: Claude Code ignores the repository's AGENTS.md**

*Symptom.* A repository contains `AGENTS.md`, a markdown file of project instructions, but Claude in Claude Code doesn't seem to know what it says.

*Confirm the problem.* Run `/memory` and look for the path of the `AGENTS.md` in the list. On versions before v2.1.280, neither `/memory` nor `/context` listed an `AGENTS.md` that Claude read directly, so ask Claude what its project instructions say instead.

*Work through these checks in order.*

1. **Look for a competing file.** This is the usual cause. By default, Claude Code reads `AGENTS.md` only when no `CLAUDE.md`, `.claude/CLAUDE.md`, or `CLAUDE.local.md` exists in the working directory or in a directory above it. Your personal `~/.claude/CLAUDE.md` doesn't count. If you find one of these files, Claude reads it instead of `AGENTS.md`, unless **Project instructions** is set to `claude-md-and-agents-md`.

2. **Check the version.**

   ```bash
   claude --version
   ```

   You need v2.1.277 or later. Before v2.1.281, some sessions couldn't load `AGENTS.md` either, such as sessions on Amazon Bedrock or sessions with telemetry disabled. On those versions, update to v2.1.281 or later.

3. **Check the setting.** In a terminal session, type `/config` to open the settings panel. **Project instructions** should not be set to `claude-md` or `managed-only`. If the panel doesn't show the setting at all, your session is one that can't load `AGENTS.md`.